**Q: I keep seeing `[ref_2]`-style tags in examples for Claude's browser toolset. Who produces those, and does search output need its own format?**

Your executor, the code that carries out Claude's browser calls, produces them. In the browser use tool (`browser_toolset_20260801`), `read_page` returns the accessibility tree with each element tagged by a reference such as `[ref_2]`. The search member, `find`, reuses that tagged format, so no second format is needed.

A `find` call describes the element in plain language through `query`:

```json
{ "query": "search field" }
```

Another typical query is `"add to cart button"`. Return no more than 20 matches. The Claude API states that limit to Claude without enforcing it, so your executor has to apply it.